**An example for Claude Managed Agents calls `followSession(runCtx)`, but my compiler says it's undefined and I can't find it in the Anthropic Go SDK. Which package exports it?**

None does. `followSession` is a placeholder name for a function that you write from the ordinary stream-events loop: open the stream, send the `user.message`, answer `ask` calls, and reconnect until the turn ends. It runs beside the session tool runner, the SDK helper that executes custom tools. One cancellable context links the two:

```go
runCtx, stop := context.WithCancel(ctx)
go func() {
    defer stop()
    followSession(runCtx)
}()

runner := client.Beta.Sessions.Events.NewToolRunner(runCtx, session.ID, anthropic.SessionToolRunnerOptions{
    Tools:   []anthropic.BetaTool{runTests},
    MaxIdle: anthropic.Ptr(time.Duration(0)),
})
defer runner.Close()
```

Both receive `runCtx` rather than the parent `ctx`. When `followSession` returns, the deferred `stop()` cancels `runCtx`, and the runner stops.